**`https://pivot.claude.ai` and the shared store**

`https://pivot.claude.ai` is the address that serves every Claude for M365 add-in. That includes the per-app store listings, an enterprise sideload (an install made from a manifest rather than a store listing), and a custom manifest that points the add-in at your own cloud. Browser storage is keyed to the address, so on a given device all of these installs read and write the same store.